"Do I have to run this file again?" asks an engineer at a solar installation firm whose Claude assistant drafts customer quotes. Yesterday she ran the setup file for the company's new Amazon S3 bucket, closed her browser, and today she is back at the same screen.

She is in the Claude Console's **Connect storage** dialog, which sets up customer-owned storage for Enterprise Frontier Safeguards (EFS). EFS is in beta, and this storage keeps a workspace's Sealed Safety Data in a bucket in your own cloud account. The dialog's **Create in AWS** step offers three ways to create the AWS resources: **CloudFormation**, **Terraform**, or **Your own tooling**. Someone arriving for the first time selects one and then creates the resources. Since she has already run this step's file, she skips the choice and goes straight to **Test setup**.